Priya leads a payments team and wants every Claude Code cloud session on her company's machines to follow the team's conventions, kept in `/opt/team-instructions.md`, without losing the instructions Anthropic sends for the session.

In a Claude Code self-hosted environment (public beta on Team and Enterprise plans), she can do this in the wrapper script, the executable the runner starts in place of the Claude Code binary. On Claude Code v2.1.283 or later, the wrapper leaves the control plane's prompt file flags in `"$@"` and passes only her own text:

```bash
exec "$CLAUDE_RUNNER_CLAUDE_BIN" "$@" --append-system-prompt "$(cat /opt/team-instructions.md)"
```

Claude Code uses both, with the control plane's prompt first and her text after it. Her text is still one argument, so on Linux, if it reaches 128 KB, she should move it to the runner image's `CLAUDE.md` instead.